# Diagnosing lost or rejected thinking blocks on Claude Mythos 5.2 and Claude Fable 5.2

**Symptom.** A multi-turn Messages API conversation either returns a 400 error when history is resent or continues without its earlier reasoning. Work through three causes.

**Cause 1: the client filters blocks.** Some code strips `thinking` blocks that look empty before saving a turn. With Claude Mythos 5.2, send every `thinking` block back unchanged on every turn, and include the empty ones.

**Cause 2: a different account replays the conversation.** The API drops Claude Mythos 5.2 thinking blocks that were produced by another account. Send each stored conversation through the account that created it, or through an account linked to that one.

**Cause 3: earlier content changed.** Claude Fable 5.2 treats thinking blocks as invalid when content before them has changed between requests, and the rule applies as written to Claude Mythos 5.2. The triggers are an edited earlier message, a rebuilt `system` or `tools` value, and compaction on the client. The outcome depends on `prefix_mismatch_behavior`. The default, `"error"`, gives a 400 error. With `"drop_block"`, the API drops the invalid block.

**Test for cause 3.** Run this test if your code assembles the `messages` array itself:

1. Run a session against `claude-mythos-5-2` with the `thinking-binding-controls-2026-08-01` beta header and `prefix_mismatch_behavior: "drop_block"`.
2. Log `input_transformations`.
3. Fix the edit behind each `prefix_binding_mismatch` entry.

**Lasting fix.** Make the history append-only, which means that new turns are added at the end and nothing earlier is altered. The same discipline keeps the prompt cache warm.